# Briefing: Measuring Design and Planning in an AI-Native SDLC

Anthropic's AI-native SDLC playbook, published August 21, 2026, pairs leading and lagging indicators for its plays. Three committed files supply much of the data: `intent.md` (the request), `spec.md` (the requirements and design) and `plan.md` (the implementation plan approved in Claude Code's plan mode).

| Play | Leading indicator | Lagging indicator |
|---|---|---|
| Design | Time from the `intent.md` commit to the `spec.md` commit for the same change, compared with the old requirements-plus-design cycle | Requirements rework after build starts |
| Plan mode | Share of changes merging from the first implementation pass; time from plan approval to merged PR | Rework cycles per change; how often the merged diff still matches `plan.md` |

**Where the numbers come from.** The Design figures are read from git. The leading one is two timestamps. The lagging one is a count from git log of `spec.md` commits that postdate the first `plan.md` commit for the change. For plan mode, PR metadata supplies the leading data and the rework cycles.

**Practices behind the plan mode figures.** The first-pass share relates to the playbook's claim that implementation is often a single pass when the plan is solid. The diff-match measure relates to how `plan.md` is handled after approval. The file is part of the audit trail, and the PR review play in Stage 5 (Deploy) checks the final diff against it. When the implementation departs from the plan, the playbook says to revise `plan.md` in that same commit, and it suggests considering a hook that enforces synchronization between plan and code.